**A `fullscreen` request where the side panel can't open**

`app.requestDisplayMode({ mode: "fullscreen" })`, called from a click or key handler in an MCP App view, normally moves the view to Claude's side panel. A view is one rendered instance of the app's UI. In some conditions the side panel can't open, such as in a narrow window or in a browser without `Element.moveBefore`. There the view opens full screen, provided that Claude offers that mode.